The Data Integrity Rules are ten instructions in the S&P Global tear-sheet skill (partner-built plugin, Anthropic's anthropics/financial-services repository) that override everything else in the skill. Rule 1 states that "S&P Global tools are the only source for financial data" and forbids filling gaps with training knowledge, which may be stale or wrong. Rule 2 tells Claude to label what it can't find, writing "N/A" or "Not disclosed" rather than silently omitting a row from the tear sheet.